**We've never had automated quality tests for our Claude API extraction job. If I eyeball some before-and-after responses, does my latency fix count as verified?**

It counts as a cheap check, and a worthwhile one, but it falls short of verification. Take a sample of real inputs, run the current setup and the changed one, and read the old and new outputs side by side.

The results still get the label "quality not checked", and they show a direction ("this looks faster") and nothing stronger. Calling a change a win takes two things: an eval showing that quality held on your workload, and a measurement showing that the wait fell. If you want that stronger claim, `/claude-api build-eval` builds an eval for the project.